**What the Metaview plugin does in Claude**

The Metaview plugin, according to its Claude marketplace listing, brings Metaview's hiring intelligence into Claude. The listing names two groups of activities. First, users can search, analyze and extract insights from their recruiting data. Second, they can query conversations, source candidates and start outreach. Metaview describes itself as "The AI platform for recruiting."